For a sales demo, a point-of-sale startup needs one huge file of made-up products, orders and receipts. The developer estimates 220,000 tokens and wants Claude Opus 5 to write it in a single response so that the order numbers stay consistent.

An ordinary call cannot hold that much. On the synchronous Messages API, where the caller waits for the reply, Claude Opus 5 has a max output of 128K tokens. The model has a second, higher limit on the Message Batches API: up to 300K output tokens, as a beta feature. To get it, submit the request for `claude-opus-5` as a batch and send this beta header:

```text
output-300k-2026-03-24
```

Both conditions matter, since the 300K limit is tied to the Message Batches API and to that header. Batch API requests also cost 50% less on input and output.